Asked to "look over the benchmark" for a natural-language-to-SQL tool built on the Claude API, an engineer reads the scoring function, finds it reasonable and nearly signs off. She suspects that she has missed whole categories of problems but has no map of them.

An eval health audit, as used for evals on Claude Platform, covers five areas, each with its own question:

1. **Task design:** are the cases right?
2. **Harness design:** is the scaffolding that runs the cases right?
3. **Metrics hygiene:** are cost and latency measured correctly?
4. **Grader design:** is the scoring right?
5. **Signal:** can the eval detect the change you are after, with enough signal for the decision?

Her read of the scoring function touched only the fourth. She turns the other four into headings and works through each one in the eval's actual code, config and data.